**Q: Our Claude login runs on OIDC. I've clicked all through Enterprise applications and can't find where the token's email is set. Where is it?**

For an OIDC app in Microsoft Entra ID, go to App registrations in Entra Admin Center, not Enterprise applications. Find the Claude OIDC app, click "Token configuration," and check the `email` optional claim. If `email` isn't configured as an optional claim, add it on that page. Then cross-reference the claim with your SCIM attribute mapping, the setting that decides which email gets provisioned to Claude, to confirm that the two match. This check is for OIDC apps only, on Claude Enterprise plans and Console organizations that use SCIM provisioning.